**How do I name an agent's version when starting a Claude Managed Agents session in Ruby? So far I've only passed the ID.**

Switch to the typed hash. In the Ruby SDK, `client.beta.sessions.create` accepts the bare ID you've been using, `agent: agent.id`, and also a hash with three keys: `type` set to `"agent"`, `id` and `version`.

```ruby
session = client.beta.sessions.create(
  agent: {type: "agent", id: agent.id, version: agent.version},
  environment_id: environment.id,
  async_tools: {type: "enabled"},
  title: "Quickstart session"
)
```

Here `agent` is the object returned by `client.beta.agents.create`, and `environment` is an existing environment. Agents are versioned: an update that changes one creates a new version. Both forms refer to an agent that must already exist.